You might want Claude Code to show a clickable link in its footer whenever an ID turns up in the conversation, and you might prefer not to write any script for it. A custom status line is the wrong tool here, because it runs a shell script you configure. The script-free way to get those link badges is the `footerLinksRegexes` setting.